Under its heading "How to use this file", the AI Governance Currency Watch in Anthropic's AI Governance plugin (`ai-governance-legal`, repository anthropics/claude-for-legal) gives the plugin's skills a caveat to attach whenever they cite an effective date, threshold or obligation in AI law. The wording is: "AI law is moving fast — this date/rule may have changed since my training. Verify at [source]. See `references/currency-watch.md` for the live list." The bracketed placeholder is filled with a place where the reader can confirm the rule.